An account credit on a web-purchased Claude Pro, Max, or Ultra plan holds excess value left over from a plan change. It arises for some changes made in the middle of a billing cycle, when one cycle of the new plan costs less than the value remaining in the old plan's current cycle. The excess is stored on the account and is used automatically to pay towards future invoices.